# Which Enterprise Frontier Safeguards errors clear with time?

A platform that offers Enterprise Frontier Safeguards (EFS) to its customers on Claude Platform meets some errors that pass after a short wait and others that a repeated request will never fix. Telling them apart decides whether an engineer waits, changes something or escalates.

**A one-minute wait.** After a workspace gets a bucket, Messages API requests can return a 503 error named `storage_not_ready`. Try again in a minute, and verify the setup before sending real traffic.

**A few minutes, then action.** A workspace with EFS on can refuse requests with a 400 approval error such as `storage_not_approved`. Two causes have nothing to do with timing: the request carries no approved user profile ID, or the request is the platform's own, which should not go through that workspace. The other two involve the customer's `storage` and `human_review_exemption` features. If either is still `inactive` after a few minutes, follow the fix for an inactive feature. If both are `active` and refusals continue a few minutes later, ask the Anthropic account team.

**No benefit from retrying.** A 404 error on reading a message persists in two cases. An access token can't read a message in the organization that carries the customers' traffic. No credential of either kind, key or access token, can read a message from a workspace that is linked to a user profile or once was.

**A retry to avoid.** Registering a customer's bucket with that customer's user profile ID can return `grant_required`. Dropping the ID and sending the registration again is the wrong response. Contact the Anthropic account team instead.